**A migration that must stop and ask**

Halfway through a database migration started from Claude Code, Nadia's tool finds two candidate schemas and needs someone to choose. Until now, it has failed and asked to be rerun with a flag.

A task under the Model Context Protocol (MCP) tasks extension can pause instead. Her server's `tasks/get` response sets `status` to `input_required` and includes `inputRequests`, an object that maps a key she chooses, such as `pick-schema`, to `{ method, params }`. Claude Code answers through `tasks/update` with `{ taskId, inputResponses }`, where `inputResponses` maps `pick-schema` to that request's result.

Claude Code answers each key once, so a second question needs a new key. Keys beyond 16 per task are ignored. The `elicitation/create` method reaches a person in interactive terminal sessions, and when Claude Code can't serve a request, it asks the server to cancel the task.